**Q: Why does Claude Code flag my `find -exec sh -c` cleanup? `$1` gets its value from `{}`.**

Look at the quotes. When a `-c` script is double-quoted, the invoking shell expands its variables before the inner shell receives the script:

```bash
find . -name '*.tmp' -exec sh -c "rm -rf \"$1\"/*" _ {} \;
```

This command expands to a removal from the filesystem root, once per match. Claude Code therefore treats it as a critical-path removal, which is an `rm` or `rmdir` aimed at a protected directory such as the root or your home directory.

A single-quoted script that binds `$1` to a real value isn't flagged:

```bash
sh -c 'rm -rf "$1"/*' _ {}
```